Picture an admin who sets up a new Claude Platform organization and, moments later, refreshes a linked cloud account in Anthropic's Verification Portal. The refresh comes back without linking the organization. Because the organization is so new, the admin's next move is to pause for a few minutes and press **Refresh** again on that account. The message that signals this situation reads “No Claude Platform organization was found for this account”.